**Gateway rejects `per-turn-control-2026-07-01`. What is it, and can I stop it being sent?**

It is a beta value that Claude Code sends with newer models. Claude Desktop v19.28495.1 (2026-12-15) introduced it for third-party (3P) deployments, so a gateway that refuses the value can make messages fail.

If that is happening to you, set `toolSearchEnabled` to `false`. Since that release, the setting leaves `per-turn-control-2026-07-01` out of requests. The cost is that the same setting turns off tool search, so you lose that feature while it is `false`.